**Flat, screen-reader friendly output in Claude Code**

People who use a screen reader can have Claude Code print plain, flat text and leave out animations and decorative borders. Three controls touch this mode: the `axScreenReader` setting, an environment variable, and the `--ax-screen-reader` flag, which wins over the variable. The variable, available since v2.1.181, is `CLAUDE_AX_SCREEN_READER`: `1` enables the mode, and `0` disables it even if `axScreenReader` is `true`. Placing it in project or local settings does nothing. This shell session runs with the mode forced off:

```bash
export CLAUDE_AX_SCREEN_READER="0"
claude
```